**Q: Before I flip our agents over to a self-hosted sandbox, what should I audit for breakage?**

Look for four cloud environment features. Each one stops working once Claude Managed Agents (beta) sessions run in a self-hosted sandbox on your infrastructure instead of an Anthropic-managed container:

- **`file` and `github_repository` session resources.** You stage input files and mount the GitHub repository yourself.
- **Repository skill discovery.**
- **Environment variable credentials in vaults.**
- **Preinstalled runtimes and packages.** The sandbox has only what your worker, the program running the agent's bash and file tool calls, provides.

If you use Claude Platform on AWS or Claude Models on Google Cloud (Anthropic managed), add memory stores to the audit, since self-hosted sessions can't use them there.